**Q: The answers I get from an AI model all sound equally sure of themselves. How can I tell whether it really covers the obscure corners of my field?**

Run a coverage probe, the first probe of the Outsider Test exercise in Claude Academy's AI Capabilities and Limitations course. Choose one mainstream topic from your field, something any informed colleague would know, and one niche topic, such as industry-specific jargon or a regional regulation. Ask the model about each and compare the two answers for depth and accuracy. Also watch the tone. Note whether the model signals uncertainty differently between the two, or whether both answers arrive with the same confident tone. The comparison shows where its knowledge of your domain is well-stocked and where it is thin.